Two credentials can replace a Compliance Access Key that was created without `read:compliance_activities` and without `read:org_audit`. One is a freshly created key with `read:compliance_activities` included. The other is a Claude Console Admin API key, provided it carries that scope, which is not the case for keys made while the Claude Compliance API was not enabled. Until the switch, the old key keeps receiving a 403 from `GET /v1/compliance/activities`, the Activity Feed endpoint.